**Decision Guide: How Many AI Pilots to Launch**

Anthropic's Enterprise AI Transformation Guide ties the scale of an organization's first pilots to its score on a readiness matrix. The matrix appears in Chapter 06, "Your AI transformation starts today," which holds that success starts from an accurate view of current capabilities and a clear understanding of the path ahead. The chapter recommends completing an honest evaluation before the first few pilots begin. An organization scores itself from 1 to 6 on each of eight dimensions, adds the results, and finds its band below.

**Is the total between 30 and 48 points?**
This band is labeled High Readiness. Anthropic's advice is to launch a comprehensive transformation, with multiple pilots running across functions.

**Is the total between 16 and 29 points?**
This band is labeled Moderate Readiness. The recommendation is to begin with 3-5 strategic pilots and to address foundational gaps while those pilots are under way.

**Is the total between 8 and 15 points?**
This band is labeled Building Readiness. The organization is advised to secure executive sponsorship and establish governance first, and then to launch 1-2 narrow pilots.

The three recommendations differ in sequence as well as in size. The lowest band sets preconditions that come before any pilot, the middle band pairs pilots with work on the gaps, and the highest band moves directly to a broad program. The boundaries are exact: 15 points is Building Readiness while 16 is Moderate, and 29 points is Moderate while 30 is High.